**What goes at the top of a Ruby disk-upload script**

One line of setup comes before a local file is uploaded to the Claude Files API from Ruby. The location has to be expressed as a `Pathname`, because a bare `String` would be sent as the content itself. `Pathname` comes from Ruby's standard library, so the script loads it with `require "pathname"` ahead of `client.files.upload`. Use the Anthropic Ruby SDK 1.64.0 or later; the Files API is out of beta and takes no beta header.

```ruby
require "pathname"

part = Anthropic::FilePart.new(Pathname("agenda.txt"), content_type: "text/plain")
file = client.files.upload(file: part)
```